**Q: I sell on Etsy and use Claude. Is there anything that helps set up sizes, colours and custom text boxes on my listings?**

Yes. Variations & Personalization for Etsy, a plugin listed in the Claude marketplace, covers both jobs. Variations are the choices such as sizes, colours and styles, and the plugin sets them up with a price and stock for each combination. Personalization means the fields that buyers fill in themselves, and the plugin can create text, dropdown and photo upload fields. According to its listing, the seller sees the full grid of combinations before anything goes to the Etsy listing, so prices and stock counts can be looked over first.